**The `claudeCode.` settings prefix**

`claudeCode.` is the prefix that begins the full name of every setting in the Claude Code VS Code extension. The setting `useTerminal`, for example, has the full name `claudeCode.useTerminal`, and `autosave` becomes `claudeCode.autosave`. To change any of these options, open VS Code's settings with `Cmd+,` on Mac or `Ctrl+,` on Windows and Linux, then search for the full name.